**Q: I thought Claude Code read all its instruction files once at startup, yet my `InstructionsLoaded` hook fired again mid-session. Bug?**

That is expected behavior. The `InstructionsLoaded` hook event fires when a CLAUDE.md file or a `.claude/rules/*.md` file is loaded into context, and loading can happen at two times. Files load at session start, and files can also be lazily loaded later during a session. The event fires in both situations.

A mid-session firing therefore tells you that one of those instruction files was just brought into Claude Code's context. This makes the event handy for seeing which CLAUDE.md or rules files get loaded and when, and your handler should be ready to run more than once per session.